The final summary of the Decision & Notification subskill, displayed in Step 5 of this stage of Anthropic's Prior Authorization Review Skill, changes with the outcome. For an approval it lists the authorization number, valid dates, approved services, any limitations and a brief rationale. For a denial it gives specific denial reasons with policy references, plus appeal rights information. For a pending decision it shows the response deadline and the list of required documentation.